Key rotation at a parcel-tracking service happens quarterly, and the platform engineer wants it fully hands-off: a scheduled job would mint a fresh Claude API key, deploy it, and switch off the old one. He can't find an endpoint for the first step.

No such endpoint exists. The Admin API, Claude Platform's programmatic interface for members, workspaces, invites, and API keys, cannot create API keys. New keys are created in the Claude Console. For keys that already exist, the Admin API does three things: it reads them, renames them, and changes their status.

The rotation splits into a manual part and an automated part. A person creates the replacement key in the Claude Console. The job uses the Admin API to read existing keys and audit each key's `expires_at`, rename keys so their purpose is clear, and change the old key's status once the new one is deployed.